**Q: The server I want for my Cowork plugin is in the MCP directory, but its entry has no URL. I assume that means I can't reference it?**

You can still reference it. Some MCP directory entries have no `url` because their endpoint is dynamic, and Anthropic's create-cowork-plugin skill covers this case: a plugin can refer to such a server by name instead. The condition is that the server name in the plugin's MCP config, the `.mcp.json` file at the plugin root, matches the name of the directory entry. When the two names match, the reference is treated the same as a URL match.